**Running and matching behavior: steps 5 and 6 of Anthropic's code migration process**

Anthropic's article "How Anthropic runs large-scale code migrations with Claude Code" (July 16, 2026) describes a six-step process for porting a production codebase to a new language with AI agents. Steps 4, 5 and 6 compile the code, run it and match its behavior, and all three use the same implement, review and fix loop.

Step 5 draws its work from the smoke test. The crashes it produces are a mechanical source of truth, much like the compiler's error list in step 4. They are grouped by root cause, and adversarial subagents review those groups.

Step 6, the final step, compares how the programs behave across the old and new codebases. By this point the files have been translated, compiled and smoke tested. They are sharded and run against the test suite. "Fixer agents" take the failed tests and review them against both codebases, and adversarial reviewers check the resulting fixes.

Rebuilding is handled by a build daemon, the only process allowed to rebuild the binary. Fixers write patches. The daemon batches those patches, rebuilds once, re-runs the affected tests and feeds the results back. This arrangement serializes the most expensive operation instead of letting multiple agents trigger it independently.

A failure that repeats across many tests is treated differently from an isolated one. In that case the fix moves upstream: the engineer amends the translation rule that produced the bug and regenerates only the files that rule touched.